**`workspaces.rate_limits.list()`**

`client.beta.organization.workspaces.rate_limits.list(workspace.id)` returns only the rate limit values that have been overridden for a workspace in a Claude Console organization, not its full effective limits. An empty result means the workspace has no overrides and inherits the organization limits. The method is part of the Admin API wrapper in the Python SDK, available from `anthropic` 1.1.0, and needs an admin credential such as an `org:admin` OAuth token or an Admin API key.

```python
overrides = list(client.beta.organization.workspaces.rate_limits.list(workspace.id))
if not overrides:
    print(f"{workspace.name} inherits the organization limits")
```